"It says something about the certificate," a junior developer told the platform lead at a boat-charter marketplace, whose self-hosted Claude Managed Agents server was having trouble with mail for risk detection alerts. The lead asked for the exact words, because the server has two certificate messages for mail and each needs its own repair.

| Text in the log | Repair |
| --- | --- |
| `the certificate is not valid for the configured host` | Set `mail.host` to a name on the certificate. |
| `the certificate is signed by an authority this host does not trust` | Use a certificate from an authority that the server trusts, or have the server trust your own certificate authority. |

The first is a mismatch between the configured name and the certificate. The second concerns who signed it. Either message also appears in `check-mail` output, and either fix ends with a server restart.